**SSH sessions copy the device's enabled plugins**

An SSH session in Claude Desktop on third-party (3P) starts with the app copying the device's enabled plugins to the host. This has a consequence for automatic plugin updates. Even on an SSH host where Claude Code makes no updates itself, a plugin that a local Code session updated on the device can still reach the host through that copy.